A batch script that hits a 429 or 5xx response from the Claude API does not fail on the first error when it uses an Anthropic SDK. The SDK sends the request again on its own, waiting longer each time (exponential backoff), with two retries by default. When that count does not suit the job, the option to adjust is `max_retries`. Extra attempts do not help with a 429 caused by the monthly spend cap, since those requests fail until access resumes.